**Q:** Saw `AnthropicBeta` in a snippet with no imports. Guessed `com.anthropic.models.beta.messages.AnthropicBeta`. Compile error. Where is it, and what is it?

**A:** Drop the `.messages` segment. `AnthropicBeta` is the type in the Claude API Java SDK that defines the beta-flag constants, and its package is `com.anthropic.models.beta`:

```java
import com.anthropic.models.beta.AnthropicBeta;
```

The two package names look alike, which explains the wrong guess. `com.anthropic.models.beta` is where the flag constants are. The longer `com.anthropic.models.beta.messages` contains the beta-endpoint types, such as `BetaMessage`, `BetaStopReason` and the beta version of `MessageCreateParams`, which are the ones used with `client.beta().messages()`.